A head of engineering at a bank has been asked to plan the overhaul of an aging core system with AI coding agents. She has plenty of material on the coding itself and wants advice on how to organize the people and approvals around it, preferably from engineers who have done this with real customers.

Anthropic published an article on that question on September 23, 2026: "How to prepare for AI-driven code modernization projects," by Jonah Ezekiel and Lexie Tonelli. It belongs to the Notes from the Field series, in which Anthropic's forward deployed engineers share best practices inspired by real customer deployments. The article draws on their experience managing large code modernization projects and covers how to organize such projects with Claude Code for critical systems and regulated enterprises. It is listed as a 19-minute read.